**Q: Every model in my Claude fallback list refused. What does a non-streaming call hand back, and how does that differ from a successful handover?**

A: When the list runs out, the client-side refusal fallback middleware (beta) returns the last refusal unchanged, so your code should still check for `stop_reason: "refusal"`.

When a fallback model does answer, the message starts with one `fallback` block for each handover, meaning two handovers produce two blocks ahead of the content. The PHP SDK is the exception: it adds a block only for a retry that carried a credit token. The message's `usage` belongs to the last request alone, so it isn't a total across the refused attempts.